# Troubleshooting: a Claude API file download fails

**Symptom:** a call to the Claude API's Download File endpoint, `GET /v1/files/{file_id}/content`, returns an error instead of the file's content.

**First step:** read `error.details.error_code` in the response body. The endpoint's specific error codes appear as the value of that field. Five of them share HTTP status 400, so the status alone does not tell them apart.

## `file_not_downloadable` (HTTP 400)

The file has `downloadable: false`. Downloads work only for files that a tool generated, the code execution tool being one example. Check where the file came from: if no tool created it, this endpoint will not return its content.

## `file_expired` (HTTP 404)

The time in the file's `expires_at` field has passed. The content is no longer available once that happens.

## Other codes with HTTP 400

Four more codes can come back from Download File, each with status 400:

- `claude_code_key_creator_not_member`
- `cmek_key_disabled`
- `cmek_key_network_blocked`
- `organization_on_hold`

## None of these codes match

The six codes above are not the only possible failures. Every Claude API method can also return the general HTTP errors, and Download File is no exception. Error handling for this endpoint therefore needs a path for failures that match none of the six specific codes.